The clinical-trial-protocol skill in Anthropic's `anthropics/life-sciences` repository lists several monitoring activities besides source data verification. Monitors review regulatory documents: institutional review board (IRB) approval, informed consent forms (ICFs), the principal investigator's CV, training documentation and the delegation log. They verify informed consent and eligibility for a sample of participants, and confirm that serious adverse events (SAEs) were reported to the sponsor and IRB within required timeframes. They also check drug/device accountability records, identify protocol deviations and review data quality.